Priya maintains software for a corporate training firm. Her trainers want a roster that shows each group's title, who is in it, and each person's status, but so far she only has a list of IDs where names should be.

In the Zoom Windows Meeting SDK, the information is split across two objects. The breakout room object, `IBOMeeting`, gives its name through `GetBOName()`, its user IDs through `GetBOUserList()`, and one user's `BO_USER_STATUS` through `GetBOUserStatus(userId)`. The person's name comes from the Data interface, `IBOData`, which reads breakout room information. Priya passes each ID to `GetBOUserName(userId)`.

```cpp
std::wcout << L"  Room: " << room->GetBOName() << std::endl;
IList<const zchar_t*>* users = room->GetBOUserList();
if (users) {
    for (int j = 0; j < users->GetCount(); j++) {
        const zchar_t* userId = users->GetItem(j);
        BO_USER_STATUS status = room->GetBOUserStatus(userId);
        std::wcout << L"    - " << data->GetBOUserName(userId)
                   << L" (status: " << status << L")" << std::endl;
    }
}
```